Gareth administers Claude platform settings for a travel startup. He tries to switch off review by Anthropic's staff for one team area, and the request comes back refused with a complaint about where transcripts are kept.

He has hit `error_code: "transcripts_storage_required"`, an HTTP 400 from the beta Workspaces API on the Claude platform. It is returned when a request would leave a Workspace with `inference_data_privacy.human_review` disabled and `inference_data_privacy.transcripts_storage` not set to External Storage.

The reason lies in who does the reviewing. With human review disabled, the organization reviews its own flagged requests, and for this Workspace it can receive them only in that storage. Without it, the flagged requests would have no way to reach Gareth's company. To turn human review off on this Workspace, he needs `inference_data_privacy.transcripts_storage` set to External Storage as well.